**Q: On Amazon Bedrock I add `anthropic-beta` to my InvokeModel calls, same as on the Claude API. Isn't that header universal?**

It isn't. On Amazon Bedrock, the place for Claude beta names depends on which API you call. The InvokeModel API looks in the request body and doesn't read them from a header. Put them in an array called `anthropic_beta`, spelled with an underscore, with each name as its own element:

```json
"anthropic_beta": ["feature1", "feature2"]
```

Claude in Amazon Bedrock, meaning the `bedrock-mantle` endpoints, is the option that does accept the `anthropic-beta` header. For your InvokeModel calls, move the names out of the header and into the body array, replacing `feature1` and `feature2` with the exact beta names.